**Finding out why Claude Code switched its display**

An IT support technician, Dwayne, gets a ticket from an analyst: Claude Code used to fill the terminal like `vim` does, and now it scrolls like ordinary output. The analyst remembers a crash but no message. Dwayne wants evidence before changing anything.

The analyst is in the classic renderer instead of fullscreen rendering, Claude Code's research preview mode on the alternate screen buffer. Claude Code falls back this way when a fullscreen session crashes before starting successfully, and after two such failures later sessions print nothing about it.

The check is one command inside the conversation, with no argument:

```
/tui
```

It prints which renderer is active. While a failed fullscreen start is the reason for the classic renderer, the `Current renderer` line says so, which gives Dwayne his confirmation.